**`inferenceGatewayApiKey` and `inferenceGatewayAuthScheme` (Claude Desktop on 3P)**

`inferenceGatewayApiKey` is a string key, available since Claude Desktop 1.2581.0, that holds the API key for the inference gateway configured in Claude Desktop on third-party (3P). `inferenceGatewayAuthScheme`, available since 1.3036.0, decides how the gateway credential travels on the wire. With `bearer`, the default, the app sends `Authorization: Bearer`. With `x-api-key`, the app puts the credential in an `x-api-key` header.

```
inferenceGatewayAuthScheme: "x-api-key"
```